**Passing output of the `drop_block_probe.py` self-test**

A pass in the self-test of `drop_block_probe.py`, the Python probe for preserved thinking on models such as Claude Mythos 5.1, is read from the `input_transformations` array of two Claude API responses. The honest replay, which resends the minted `thinking` block as turn two with nothing altered, shows:

```text
input_transformations: []
```

The replay with an edited first user message shows a single entry, whose `reason` is `"prefix_binding_mismatch"`:

```text
{"type": "thinking_dropped", ...}
```